A skill that only reads files and fetches web pages needs two tools declared, `Read` and `WebFetch`, and a skill that runs no shell command should never list `Bash`. Listing a tool gives the skill no new capability; it only approves that tool in advance. The frontmatter field where this declaration goes is `allowed-tools`, written for example as `allowed-tools: Read, WebFetch`. Anthropic's Small Business plugin sets this declare-only-what-the-steps-use rule in `skill_authoring.md`, the reference its build-agent skill follows when creating skills.